**Web automation and testing from Claude Code**

When a task in Claude Code involves automating something on the web or testing in a browser, the relevant feature is the Chrome browser integration. A developer who wants it enabled can turn it on from the command line at launch. The CLI flag for this is `--chrome`, so the full command is `claude --chrome`.